A security vulnerability in a Model Context Protocol server is not grounds for taking that server out of the official registry, so vulnerable servers can appear among its entries. Keeping the registry open and leaving moderation to downstream subregistries, like the GitHub MCP Registry, is the stated reason. This position comes from the MCP Registry Moderation Policy, which applies to the official MCP Registry (in preview) and tells consumers to assume minimal-to-no moderation.